Three greenhouses are calibrating their sensors at the same time, each as a slow job that a farm assistant started through Claude. The jobs have now ended, one with an error, and the developer needs to report each outcome clearly.

With async tools on the Messages API, a call that was first answered with `status: "running"` gets its final result as a second `tool_result` block with the same `tool_use_id`. In Python, where `future` holds the finished background job:

```python
error = future.exception()
if error is None:
    result = {"type": "tool_result", "tool_use_id": tool_use_id, "content": future.result()}
else:
    result = {"type": "tool_result", "tool_use_id": tool_use_id,
              "content": f"{greenhouse}: {type(error).__name__}: {error}",
              "status": "failed"}
```

A success carries the output and no `status`. A failure has `"status": "failed"` and names the work, the error type and the message. Repeating the greenhouse name in both cases can help Claude tell the calls apart. A block can't have both `status` and `is_error`.